**After an update, our Claude Desktop users got a prompt to allow our gateway address, and nothing connects until they click. Why, and can we skip it?**

Claude Desktop v1.28929.0 (2026-08-11) added the gateway address, `inferenceGatewayBaseUrl`, to the one-time bootstrap consent prompt in third-party (3P) deployments. The prompt appears when a bootstrap server (the server the app fetches its configuration from) delivers that address and the bootstrap URL was not set through device management. Each user is asked once at launch, and again if the address later changes. The app does not connect to the gateway until they choose Allow. Existing installs prompted the first time they started that version.

To accept the address for everyone in advance, set `trustBootstrapDelivery` to `true` in your device-management profile or local configuration file.